Server-managed settings in Claude Code need approval before they apply, as of version 2.1.251, if they do any of four things: terminate sandbox TLS, route sandbox traffic through the user's own proxy, inject credentials, or weaken sandbox isolation. The same release improved the managed settings approval dialog, which now lists only the settings that changed since the user last approved them.